`MessageCreateParams.builder()` starts building the parameters of a message request in the Anthropic SDK for Java. A builder sets values through chained method calls and produces the finished object with `.build()`:

```java
MessageCreateParams params = MessageCreateParams.builder()
    .maxTokens(1024L)
    .addUserMessage("Hello, Claude")
    .model(Model.CLAUDE_OPUS_5_6)
    .build();
```

Here `.maxTokens(1024L)` sets the token maximum, `.addUserMessage(...)` adds the user's text, and `.model(...)` selects the model for the Claude API request.